One failure, output that never conforms to its JSON schema, can reach client code in more than one form on Claude Opus 5.6 and Claude Sonnet 5.6. It can be a billed 200 carrying `stop_reason: "schema_enforcement_failed"`. It can also be a 400 or a streamed `error` event, raised against a request that has nothing invalid in it. Code should discard the output and route both forms to the same recovery path. The platform that uses the 400 and the `error` event for structured outputs is Amazon Bedrock.